**Does adding `speed: "fast"` to a Claude Messages API request change anything about ZDR?**

No. Zero data retention (ZDR) applies regardless of the speed setting. Fast mode, which you request with `speed: "fast"` to get up to 2.5x higher output tokens per second on supported models, uses the same Messages API endpoint with faster inference. The applicable endpoint is `/v1/messages` with `speed: "fast"`, and it is eligible for ZDR.

The eligibility comes with one qualification: restrictions apply to Covered Models. Check whether the model you call is a Covered Model before treating its requests as free of those restrictions.